An engineer at a furniture retailer is standing up a self-hosted Claude Managed Agents server for an inventory assistant and needs to know which host and port the test client should call.

The answer is the setting `server.addr`, the address that the server listens on. Left unset, it is `127.0.0.1:8400`. To choose another address, the engineer edits the server's YAML settings file, where each dot in a key marks one level of nesting:

```yaml
server:
  addr: 0.0.0.0:8400
```

The matching environment variable is `CMA_SERVER__ADDR`, and a variable overrides the file. After a restart, the startup log confirms both the value and its origin with an entry such as `server.addr=0.0.0.0:8400 (file)`.